**Questions and answers on the review-contract method**

*What is review-contract for?*
It is a skill in the Legal Productivity Plugin, found in Anthropic's anthropics/knowledge-work-plugins repository. Its stated uses are reviews of vendor or customer agreements, clause-by-clause analysis against standard positions, and negotiation strategy built on prioritized redlines (proposed wording changes) and fallback positions.

*In what order does the clause analysis proceed?*
The skill gives Claude five steps:

1. Identify the contract type.
2. Determine the user's side.
3. Read the entire contract before flagging issues.
4. Analyze each material clause against the position in the organization's negotiation playbook.
5. Consider the contract holistically, checking whether overall risk allocation and commercial terms are balanced.

*Why does the contract type come first?*
According to the skill, the type affects which clauses are most material. The types it names as examples are SaaS agreement, professional services, license, partnership and procurement.

*Why does it matter which party the user represents?*
The skill holds that being the vendor, customer, licensor, licensee or partner fundamentally changes the analysis. Its illustration is limitation of liability, whose protections favor different parties.

*Why not flag problems clause by clause on a first pass?*
Clauses interact with each other, so the skill requires a full reading first. In its words, "an uncapped indemnity may be partially mitigated by a broad limitation of liability."